The address api.markifact.com is where the Markifact connector connects. That connector is packaged with two skills, getting-started and google-analytics, and the Claude marketplace shows all three under the heading "What’s included". The plugin that bundles this one connector and these two skills is Google Analytics by Markifact, made by Markifact for Google Analytics work in Claude.